`modelPrefer1mContext` ("Use 1M wherever it’s available") is a boolean key in Claude Desktop on 3P, available since 1.28929.0. It makes each model that offers 1M context show only its 1M option in the model picker. A model listed in `inferenceModels` offers 1M when its entry sets `supports1m`. When there is no such list, a model offers 1M if the gateway's model list marks it that way.